"It can't hurt to have a smarter model on standby," says the founder of a marathon-training app whose agent reads pace graphs with Claude Opus 5.5. The standby is an advisor on Claude Managed Agents, a second model available for consultation, and Anthropic's Chartography chart-reading runs give a reason to measure it first. Opus 5.5 at `low` effort scored 70, 68 and 68 alone, and 59, 63 and 63 with a Claude Fable 5.1 advisor configured, which it consulted on 1 of 300 tasks. These runs had server-side fallback off and a safety classifier judging every tool call. Run-to-run spreads on the benchmark reached up to 10 points. If the app needs higher accuracy, the stronger model by itself is the candidate: Fable 5.1 alone at `high` averaged 80.0 with the same implementation and platform settings.